A 200 status does not always mean that Claude finished its turn. With the beta feature Resumable Messages enabled, a Claude API request that hits the limit on how long the API works on it returns 200 and reports `stop_reason: "server_timeout"`, and this can happen earlier than the timeout value. The steps used to resume after `max_tokens` apply here too, provided a resumption token came back. Two cases produce a `timeout_error` response instead: no new output exists, or a clean stop isn't possible.